**Did someone tamper with our tunnel? After a setup run, the Owner of our Claude Enterprise org sees a certificate authority we never uploaded, and the install used to work.**

When an MCP tunnel install worked before and an Owner finds that setup added a new certificate authority (CA) under **Certificates**, the install's stored CA was lost. Move the install onto the new CA with OpenSSL 3, in the cluster on Helm or on the first host on Docker Compose. The case you fear is a different one: a CA that nobody can account for means you also respond to a compromised tunnel. On a research preview tunnel, this switch applies only on release 3.0.0 or later.